**We just tried Claude Opus 4.8, and the answer lengths are all over the place. A quick lookup gets two lines, then an analysis question gets a small essay. I thought the model had one default length. Is something broken?**

Nothing is broken. Claude Opus 4.8 doesn't default to a fixed verbosity. It estimates how complex the task is and sizes its response to match. In practice, simple lookups usually get shorter answers, and open-ended analysis usually gets much longer ones, which is the pattern you're describing.

If your product relies on a particular output style or a particular amount of text, you might need to tune your prompts so that Claude Opus 4.8 produces it.